# Decision guide: reading an MCP SDK's tier before adopting it

Each Model Context Protocol (MCP) SDK tier carries different commitments. Match them to what your project depends on.

**You need the whole non-experimental specification.** Choose Tier 1 (Fully Supported). It covers all non-experimental features, optional ones like sampling and elicitation included, and passes 100% of conformance tests. New protocol features arrive before the new spec version is released, on a timeline agreed for each release according to feature complexity.

**You can wait for features but want active maintenance.** Tier 2 (Commitment to Full Support) is working toward full specification support. Expect an 80% pass rate and new features within 6 months. It also has at least one stable release, basic documentation of core features, a published dependency update policy, and either a published plan toward Tier 1 or an explanation for staying in Tier 2.

**You accept an experimental, partial or specialized library.** Tier 3 (Experimental) promises no pass rate, feature timeline, response times or minimum documentation, and it needs no stable release, dependency policy or roadmap.

## How fast will maintainers respond?

| | Tier 1 | Tier 2 | Tier 3 |
| - | - | - | - |
| Issue triage | 2 business days | A month | No requirement |
| Critical bug resolution | 7 days | Two weeks | No requirement |

Read both rows narrowly. Triage means that an issue is labeled and judged valid or not; it does not mean a fix. The resolution deadline covers only critical bugs, which are issues labeled `P0`: a security vulnerability with a CVSS score of 7.0 or higher, or a core functionality failure that prevents basic MCP operations.